A senior engineer debugging a tricky failure wants to see every action Claude takes, while a product manager checking on a prototype only cares about the outcome and finds the detail distracting. The redesigned Claude Code desktop app, released April 14, 2026, serves both with three view modes: Verbose, Normal and Summary.

The modes dial the interface along a range that runs from full transparency into Claude's tool calls down to just the results. The engineer can set the view toward the full-transparency end to follow each tool call as the failure is investigated. The product manager can choose the results-only end and skip the step-by-step record.